**After a `disableAutoUpdates` hold arrives**

`disableAutoUpdates` holds Claude Desktop updates, but an update that is already downloaded can still install. Have each user restart Claude Desktop once after the hold reaches the device, and prepare the SSH hosts, with their preinstalled remote server and Claude Code, for the version that runs after that restart. Two platforms need a further step. On Linux devices, also hold updates from apt. For the Microsoft Store package, hold updates in the Store.